Mei is an office manager at a small architecture studio, and she is writing a one-page tip sheet for colleagues who use Claude on their own iPhones. She wants a paragraph on getting the newest version of the app and wonders whether there is a special Claude procedure that she has to track down.

The manual update steps for Claude for iOS follow Apple's own App Store instructions, so her tip sheet can simply list them: open the App Store, tap the "My Account" button or your photo at the top of the screen, scroll down to see pending updates, and tap "Update" next to Claude for iOS. Mei adds that this is worth trying when the latest features are missing. For Claude for Intune, the managed Enterprise version, the IT team controls update timing if the organization installed it through Intune.